**How tightly coupled are the data-loading and HTML-producing halves of the hillclimb eval report tooling? I want to know what breaks if our storage changes.**

They are joined at one point only. An adapter reads whatever your run produced, the renderer turns the result into `report.html`, and the whole contract between them is `adapter.load(path) -> dict`. The dict that comes back has to match the hillclimb state schema (v2), whose required data fields at the top level are `metrics`, `variants` (baseline first) and `examples`. The renderer has no opinion about the origin of that data. If your storage changes, you update the loading function so that it still returns a schema-matching dict, and the rendering side stays as it is.